**Q: I assumed jumping between Claude Code turns worked in every terminal, but it does nothing in WezTerm or the built-in macOS Terminal. What am I missing?**

Those two terminals are exceptions. Turn jumping relies on OSC 133 shell-integration markers, which Claude Code emits at turn boundaries so a terminal's jump-to-previous-prompt key can move between turns. macOS Terminal doesn't act on the markers, and in WezTerm, Claude Code doesn't emit them at all. The workaround in both is to search the terminal's scrollback for the `you:` label. In Claude Code's screen reader mode, that label starts each of your messages, so each match takes you to a message you sent.